Permission policies are the Claude Managed Agents mechanism for requiring approval before an agent searches the web or fetches a page. They address a different question from domain settings such as `web_tools.allowed_domains` on a self-hosted server, which limit the sites agents can read. With a permission policy, a `web_search` or `web_fetch` call can be made to need approval before it runs.